`content_block_delta` events carry the incremental content of a streamed Claude API response. In the Python SDK, `event.delta.type` tells which field holds the new piece. A `"thinking_delta"` puts it in `event.delta.thinking`, and a `"text_delta"` puts it in `event.delta.text`. The loop below iterates a stream opened with `client.messages.stream()`:

```python
for event in stream:
    if event.type == "content_block_delta":
        if event.delta.type == "thinking_delta":
            print(event.delta.thinking, end="", flush=True)
        elif event.delta.type == "text_delta":
            print(event.delta.text, end="", flush=True)
```